**Answering a permission request versus gating a tool call**

Approving or refusing a Claude Code permission request on the user's behalf uses a nested `decision` object whose `behavior` is allow or deny:

```json
{
  "hookSpecificOutput": {
    "hookEventName": "PermissionRequest",
    "decision": { "behavior": "allow" }
  }
}
```

That shape belongs to the `PermissionRequest` hook. Four outcomes (allow, deny, ask, defer) plus a `permissionDecisionReason` are available before a tool runs through `hookSpecificOutput.permissionDecision`, which is how a `PreToolUse` hook decides.